**Telling a person what an MCP operation is doing**

Numbers such as 50 out of 100 show how far an operation has come, and a short text can add what is happening in words a person can read. In the Model Context Protocol (MCP), version 2026-07-28, a server can include that text in a progress notification or omit it. When included, it SHOULD be relevant to the progress and human readable. The field that carries it is `message`.

```json
"message": "Reticulating splines..."
```